A freelance translator named Oskar wrote a Python MCP server that lets Claude search his glossary of client terms. He never launches it by hand and never gave it an address, yet it is available each time he opens Claude Code. He wonders what is starting it, and whether his business partner can reach it too.

His file calls `mcp.run()` without naming a transport, which is MCP's term for how an app and a server exchange messages. In that case the MCP Python SDK uses the stdio transport, short for standard input and output. With stdio, Claude Code starts the MCP server on Oskar's computer for each session, and only he can use it. His partner can't connect. Sharing it would mean switching to HTTP, adding sign-in, and hosting it at a public HTTPS URL.